Users of an interior decorating chat can click "remove" on a paragraph of room measurements that they sent earlier, and the app then drops that text block from the stored user turn. The following call fails with a 400 error.

The cause is the prefix check on thinking blocks, since the edit alters an earlier part of the conversation. In Anthropic's November 9, 2026 test on Claude Opus 5.5 and Claude Fable 5.2, with adaptive thinking and `prefix_mismatch_behavior` set to `"error"`, removing a text block from an earlier user turn returned a 400 error on the Claude API. That result came from the conversation without compaction, and the test ran one conversation of each kind per model, at `high` effort with no caching.

The app can avoid the edit by leaving earlier turns intact and stating the corrected measurements in a new user turn.